Logging the body of a failed Claude API response has captured more information since August 19, 2025. From that date Anthropic placed the identifier of the request inside error response bodies, where previously it came through a header. The value is the request ID, and the existing `request-id` header remained available next to the new location.